# Troubleshooting: Claude is missing MCP tools or their results

These entries apply to an application in which your own server contains an MCP (Model Context Protocol) client, the component that communicates with MCP servers that provide tools. In both cases, start with your server's code, because your server is what sends requests to Claude. The MCP client and the MCP server do not.

## Claude answers without calling any tool

**Check:** whether the first request to Claude included the tools.

Connecting a client to an MCP server does not put tools in front of Claude. The expected order after a user submits a question is:

1. Your server asks the MCP client for the tool list.
2. The client sends a `ListToolsRequest`, which asks the MCP server "what tools do you provide?"
3. The MCP server replies with a `ListToolsResult` holding the complete list of available tools.
4. Your server makes the initial Claude request with the user's question and those tools together.

**Fix:** complete the list exchange first, then send the question and the tools in the same request.

## The tool ran, but the user never got a final answer

**Check:** whether your server made a follow-up request to Claude.

A tool result travels from the MCP server through the MCP client and arrives at your server. Claude has not seen it at that point.

**Fix:** send a follow-up request to Claude with the tool results as part of a user message. With that information, for example a list of GitHub repositories, Claude can formulate its complete response to the original question.